The project-artifact skill, in anthropics/claude-plugins-official, offers three optional status-page tabs for heavyweight software projects. Architecture covers protos, topology, a file-by-file view and trust boundaries called out as boundaries. Findings & fixes lists review or adversarial findings, with old rounds placed in `<details>`. Rollout & rollback holds the gate ramp, metrics and thresholds, rollback steps, a "goes wrong at 50%" runbook and what "done" looks like. None of them is mandatory, and a tab is added only when there is real content for it.